**Q: A colleague built a plugin of her own and shared it around. I think the Claude organization API can tell me who she gave it to. True?**

True. List Plugin Shares in the Claude platform's beta organization Plugins API returns the shares that the owner of a member-owned Plugin has given.

```
GET /v1/organizations/plugins/{plugin_id}/shares
```

Each share goes to one of three kinds of recipient: every member of the organization, an RBAC Group, or one member. The list is ordered with the most recently granted share first, so her latest grant appears at the top.